**Tutorial step: summarizing a published PDF by address with Claude citations (Python)**

A PDF that is already on the web doesn't have to be embedded in a Claude Messages API request. The `document` block can hold its address instead, and citations, the references that link an answer to its supporting passages, are enabled on that block as usual.

```python
import anthropic

client = anthropic.Anthropic()

response = client.messages.create(
    model="claude-opus-5-6",
    max_tokens=1024,
    messages=[
        {
            "role": "user",
            "content": [
                {
                    "type": "document",
                    "source": {
                        "type": "url",
                        "url": "https://assets.anthropic.com/m/1cd9d098ac3e6467/original/Claude-3-Model-Card-October-Addendum.pdf",
                    },
                    "title": "Document Title",
                    "context": "Context about the document that will not be cited from",
                    "citations": {"enabled": True},
                },
                {"type": "text", "text": "Summarize this document."},
            ],
        }
    ],
)
print(response)
```

One user message carries both parts: the document with its `source`, `title`, `context` and `citations` setting, and after it the text instruction. The `source` here has only two fields, `type` and `url`.

Changing how the content arrives means replacing `source`, whose `type` names the route. Use `"url"` for a PDF at a web address, `"base64"` for an encoded PDF, `"file"` for a Files API upload, and `"text"` for inline plain text.

A citation drawn from a PDF has this form:

```json
{
  "type": "page_location",
  "cited_text": "The exact text being cited",
  "document_index": 0,
  "document_title": "Document Title",
  "start_page_number": 1,
  "end_page_number": 2
}
```

The `page_location` type marks a PDF origin. Its start page counts from 1 and its end page is exclusive, so this object refers to page 1. Had the document been plain text, the type would be `char_location`, with a 0-indexed `start_char_index` and an exclusive `end_char_index` in place of the page fields.